**Q: We're on a Team plan and I can see a New project button on the Projects page in claude.ai chat. So Claude Code Projects are already enabled for us?**

That button doesn't settle it. On the **Projects** page in claude.ai chat or Cowork, **New project** also creates classic projects, the earlier kind that groups conversations and reference files without threads. On Team and Enterprise plans, Claude Code Projects (public beta) have to be turned on for the organization. The reliable check is to open claude.ai/code/projects/browse in a browser, a page that also loads for Enterprise **Standard** and **Chat** seats. If that page has no **New project** button, ask an Owner of your organization.